**Design note: a consultation indicator and cancel buttons for a Managed Agents client**

Our client streams sessions from Claude Managed Agents (beta, header `managed-agents-2026-04-01`) on the Claude API. The agent has an advisor, a model that the session's primary thread consults mid-turn, and we want to show each consultation and let users stop it.

**Detection.** Advice here travels in thread events, not in the `advisor_tool_result` blocks of the Messages API advisor tool. Each consultation is a thread that the platform spawns under the name `anthropic.advisor` and that terminates itself when done. We match that name in `agent_name` on lifecycle events and in `from_agent_name` on the delivery. The usual sequence is `session.thread_created`, `session.thread_status_running`, `agent.thread_message_received`, `session.thread_status_idle` (`stop_reason: end_turn`), and `session.thread_status_terminated`.

**State.** We track "thread ended" and "advice received" separately. Only `agent.thread_message_received` sets the second, because the idle and terminated events may show up ahead of the advice. A terminated thread may also never be followed by advice, as after a session-level interrupt.

**Cancellation.** Two buttons map to two scopes of `user.interrupt`:

| Button | Event | Effect during a consultation |
| --- | --- | --- |
| Interrupt session | Session-level `user.interrupt` | The advisor thread terminates and no advice is delivered |
| Skip this advice | `user.interrupt` with the advisor thread's `session_thread_id` | Only that consultation is abandoned |

**Errors.** A consultation that fails or is interrupted never fails the agent's turn. The agent gets a generic notice of the failure and continues, so the interface shouldn't mark the turn as failed on that basis.

**Rejected idea.** We considered a control capping consultations or advice length through the advisor setting. The Managed Agents `advisor` setting lacks the `max_uses`, `max_tokens`, and `caching` fields, so it offers nothing for such a control to set.